**How can Claude look things up through the Day AI Connector? Is searching limited to what's in the CRM?**

The tool list goes beyond CRM lookups, since it includes `web_search`. In all, the Day AI Connector for Claude has four search and lookup tools: `keyword_search`, `search_related_objects`, `read_object_history` and `web_search`. Their names point to searching by keyword, finding related objects, reading an object's history and searching the web. Day AI is an AI-Native CRM listed in the Claude marketplace, and according to its listing, the Connector gives Claude direct access to a user's richly-structured customer data.